**`cmek_key_unreachable`: if the 503 persists**

`cmek_key_unreachable` is first answered with a retry, but it may continue. On Claude Platform this 503 reports that Anthropic couldn't reach the workspace's customer-managed encryption key (CMEK), and its message begins:

```text
The workspace's customer-managed encryption key could not be reached. Try again shortly.
```

When repeated attempts bring the same result, check in your key management service that the key is available, or contact Anthropic support.